Key revocation under customer-managed encryption keys (CMEK) does not make safety screening metadata unreadable. Anthropic retains that metadata under Anthropic-managed encryption rather than under the customer's key, so it stays readable once the key is revoked. The metadata is derived from Anthropic's automated safety scans and includes things like pattern identifiers and match indicators. Conversation content is not part of it.